**Three strings to search for in tunnel code**

A search of a codebase for `/v1/organizations/tunnels`, `mcp-tunnels-2026-05-19` or `org:manage_tunnels` finds calls that need updating. Replace the path with `/v1/tunnels`, send `mcp-tunnels-2026-06-22` as the beta header, and give the Workload Identity Federation (WIF) token the scope `workspace:manage_tunnels`. The old calls keep functioning for the length of a migration window. They target the previous Admin API surface for MCP tunnels on Claude Platform (research preview), which carries a deprecation notice.